A team lead is deciding whether her developers should try a small add-on that shows context use above the Claude Code prompt. She wants to know what else it pulls in and who will fix it if it breaks.

The add-on is Token Weather, a Claude Code mod found under `claude-code/mods/token-weather` in the anthropics/claude-code-playground repository on GitHub. Its README lists no dependencies, and its third-party notices read "None."

On support, the README is direct. Token Weather is shared as-is as part of claude-code-playground, it is not an official Anthropic product, and no support or maintenance is implied. The README points readers to the repository's root README and LICENSE. Before trying it, she can check the plugin from the `claude-code/mods` folder:

```bash
claude plugin validate ./token-weather
```